**Resuming identical history in a new session**

An app loads a saved Claude Opus 5.5 conversation in a fresh session, under another ID, and sends `system`, `tools`, messages, and thinking blocks exactly as they were. The blocks pass, even if an unrelated request was sent just before. Splitting that history into two branches works equally well. What decides the result is whether the content ahead of each block matches what its signature captured at creation, because the prefix check ignores sessions, IDs, users, and the prior request.